**The `ant` CLI as owner of the control plane**

The `ant` CLI owns the control plane in the recommended Claude Managed Agents setup. Control plane here means creating and updating agents and environments, which the CLI does by syncing version-controlled files with `ant apply`. The other half, the data plane, is left to application code: it runs sessions using the agent ID that was stored earlier. In Ruby, that data-plane work starts with `client.beta.sessions.create`.